`allow_package_managers: false`, paired with a minimal `allowed_hosts` list, is a risk control for Claude Managed Agents (beta) cloud environments on `limited` networking. It keeps the public registries and code hosts closed, leaving a prompt injection (instructions hidden in untrusted input) fewer destinations for copying files out. The advice holds only when the environment has no `packages` field, because `packages` requires the flag to be `true`. In the Python SDK:

```python
environment = client.beta.environments.create(
    name="ticket-triage",
    config={
        "type": "cloud",
        "networking": {
            "type": "limited",
            "allowed_hosts": ["tickets.example.com"],
            "allow_package_managers": False,
        },
    },
)
```